# Questions and Answers: Threads, Channels and Memory in Claude Duet

**Where do I follow what Claude Duet is doing?**
From one thread, even after you leave your desk. Claude Duet is a proactive agent, and the work behind a goal is usually spread across several places.

**Which places can it work across?**
Your connected apps, your Claude chats and projects, and websites and services in a browser. It can notice a change in one of them and take the next step in another. Connect the apps you work in, and review which projects and sessions Claude Duet can access.

**When is a channel useful?**
Start one when a single topic begins to fill your main thread. If webinar planning is crowding out everything else, for example, give it a channel.

**Does a channel have its own memory?**
No. A channel is a separate thread, but it has the same memory.

**What does memory change in practice?**
Because Claude Duet has memory, it can become more tailored to you as you give feedback and direction.

**What kinds of direction help?**
Three are worth giving:

- *Visuals.* Request a timeline or chart when you want to understand something quickly.
- *Format.* If you like how a reply is organized, ask for that format from now on.
- *Priorities.* Say what's urgent and why, and say what can wait.